The computer use toolset, `computer_toolset_20260801`, replaces the earlier `computer_20251124` tool on Claude Fable 5.2 and Claude Mythos 5.2. Declaring it is one step, and updating the agent loop for the toolset is the other. The change is needed because both models return a 400 error for `computer_20251124` on all platforms other than Amazon Bedrock. Claude Opus 5, by contrast, accepts the earlier tool when its beta header is sent.